**Choosing columns for an inventory table**

Wen is designing a database table to mirror the agent jobs of a manufacturing company. She has been adding columns one at a time as surprises appear and would rather plan the schema once.

Her starting point is the deployment object returned by List Deployments (`GET /v1/deployments`) in the Claude API's Managed Agents beta. Anthropic's example response shows these fields:

- Identity: `id` (such as `depl_011CZkZcDH3vPqd7xnEfwTai`, with the prefix `depl_`), `type: "deployment"`, `name`, `description`
- State: `status`, `paused_reason`
- Links: `agent` (holding `id`, `type` and `version`), `environment_id`, `vault_ids`, `resources`
- Configuration: `initial_events`, `schedule`, `budget`, `async_tools`, `metadata`
- Timestamps: `created_at`, `updated_at`, `archived_at`

In that example `paused_reason` and `archived_at` are null, so Wen makes those two columns nullable.